`POST /v1/organizations/users/{user_id}/sign_out`, in beta in the Claude Enterprise Admin API, acts on the person's whole Claude account and not only on the calling organization. Sessions that the person has in other organizations end too, as do sessions on an individual plan. Membership is untouched: the member keeps both seat and role, and can sign in again right away.